After one successful experiment with on-demand instructions in Claude Code, Elias began packing everything into the same format: permanent coding standards, checks after saves, side tasks, even notes about outside tools. His setup now feels tangled.

Elias has been forcing everything into skills when other options fit better. Claude Code's customization features can be used at the same time, and each handles its own specialty. A typical setup might include CLAUDE.md for always-on project standards, skills for task-specific expertise that loads on demand, hooks for automated operations triggered by events, subagents as isolated execution contexts for delegated work, and MCP servers for external tools and integrations.

He moves the coding standards to CLAUDE.md, the post-save checks to hooks, the side tasks to subagents, and the outside tools to MCP servers. Skills keep the knowledge that Claude should apply automatically when the topic is relevant.